When a research path is blocked anyway, sunk-cost bias falls away. That is one of five benefits claimed for adversity. The other four are that it forces the researcher to think deeply about alternatives, often produces better projects than the original plan, builds critical problem-solving skills and makes the person resourceful. These claims appear under "Why Adversity Is Opportune" in the Adversity Response Planning skill of Anthropic's Bio-Research plugin.